A bootcamp student, Tomás, has written validation rules for a request body and wonders how to get a TypeScript type from them without typing every field a second time.

The Canopy build plan, a specification for a JIRA-like app kept at `prompts/canopy/BUILD_PLAN.md` in the archived repository anthropics/riv2025-long-horizon-coding-agent-demo, shows the pattern in `shared/src/types.ts`. The file imports Zod and all of the project's schemas, then uses `z.infer` to turn each schema into a type:

```typescript
import { z } from 'zod';
import * as schemas from './schemas';

export type Issue = z.infer<typeof schemas.IssueSchema>;
export type CreateProject = z.infer<typeof schemas.CreateProjectSchema>;
```

Every type in that file follows the same one-line form. The plan treats the Zod schemas as the single source of truth for request and response types, so no type is defined by hand.